# Troubleshooting: "Branch doesn't exist yet" when opening a Claude Desktop session in the CLI

**Where it appears:** In the Claude Desktop app, Claude Code is the Code tab, and each conversation there is a session that can run on your machine, in the cloud, or over SSH. This message shows up when you open a cloud session in the Claude Code CLI, the terminal-based `claude` command.

**Cause:** Cloud sessions can create Git branches that don't exist on your local machine. The CLI runs in your terminal, and the branch that the cloud session made is not yet present there.

**Fix:**

1. In the Code tab, click the branch name shown in the session.
2. Select **Copy branch name**.
3. Fetch the branch locally and switch to it, replacing `<branch-name>` with the name you copied:

```bash
git fetch origin <branch-name>
git checkout <branch-name>
```

Run the two commands in that order. The first brings the branch to your machine from `origin`, and the second checks it out.

**If the problem remains:** Claude Desktop has a built-in route to help for problems that the troubleshooting steps don't solve. Open Help → Get Support in the desktop app. The Claude support center can also be visited directly at https://support.claude.com/.